Last year the auditors traced a sales order through Rafael's department and found steps that the written documentation didn't describe. The assistant controller had updated the previous year's document lightly, while the process itself had changed.

When he drafts SOX controls documentation in Claude Cowork this year, Rafael opens the prompt from the current state, with a line such as "Here's how this process actually runs," and keeps his fresh walkthrough notes in the working folder. That opening anchors the documentation in operational reality instead of last year's narrative. As a result, the risk and control matrix, which maps each risk to its control, owner and frequency, matches what the auditors will walk. The prior-year narrative can still sit in the folder, where it supplies the format and headings.